**Will Claude Code tell me if my session transcript isn't being saved? And when does it warn that my login is expiring?**

Version 2.1.217 of Claude Code added warnings for two cases, instead of losing transcripts silently. One appears when transcript writes are failing, for example because the disk is full. The other appears when session saving is off because of an inherited environment variable.

The login-expiry warning moved later in that same release. It had been appearing 5 days before expiry, and 2.1.217 changed it to appear 3 days before.